# Design note: preparing seat tiers for new members in Claude for government

## Background

A seat tier bundles the Claude models a user may access with the amount they may spend in a given period. Since every user is on exactly one tier or is unassigned, the tier a newcomer lands on decides what that person can use. Two tier settings govern the placement.

## New members start here

This setting makes a tier the one that people start on when they join the organization. It works on self-managed tiers, which the organization creates, and on Anthropic-managed tiers, which Anthropic sets up for agencies that buy seats. Only one tier holds it at a time: turning it on for one tier turns it off for any other.

Its effect isn't limited to future members. On a tier that has both a seat limit and a mapped group, turning **New members start here** off can move provisioned users who are in no mapped group to another tier.

## Sort order

Tiers with a seat limit take new members in a sequence, and **Sort order** sets a tier's place in it. The lowest number goes first, so a tier numbered 1 comes ahead of a tier numbered 2.

## Timing the default model

On a self-managed starting tier, set the **Default model** before its users first open Claude Desktop. Setting or changing it later prompts users who have the app open to restart. A later change also arrives with a delay: it reaches users when Claude Desktop next refreshes its configuration, and the new default shows the next time they start the app.